**Q: We're a TypeScript shop and just got access to Claude Models on Google Cloud (Anthropic managed). Which npm package has the client?**

The client has its own package, `@anthropic-ai/google-cloud-sdk`:

```bash
npm install @anthropic-ai/google-cloud-sdk
```

Import the named export `AnthropicGoogleCloud` and construct it with `new`:

```typescript
import { AnthropicGoogleCloud } from "@anthropic-ai/google-cloud-sdk";

const client = new AnthropicGoogleCloud();
```

This TypeScript client talks to the Anthropic-operated Claude API through your Google Cloud project, using Google credentials. It is in beta, and you should stay on the latest release. It is not the client for Vertex AI, the Google-operated offering, whose client is `AnthropicVertex`. After construction, `client` is used like the standard Anthropic client, for example through `client.messages.create(...)`, within the platform's per-feature limits.